A reviewer on a Python codebase for a DNS-abuse investigation tool leaves a comment: "Shouldn't this have `.beta` in it?" The function fetches the URL that a customer opens to connect their Anthropic organization, and the tool calls the Claude API directly.

The code is right as written. In the Python SDK, the standard call that creates a Verification Portal enrollment link for a user profile sits outside the beta namespace:

```python
client = anthropic.Anthropic()

action_url = client.user_profiles.action_urls.create(
    "uprof_011CZkZCu8hGbp5mYRQgUmz9",
    action={"type": "enroll_end_user"},
)

print(action_url.url)
```

The first argument is the ID of the customer's user profile, and `.url` on the result is the link.

The reviewer's instinct fits another case. On Claude Platform on AWS, the link comes from a different method, `client.beta.user_profiles.create_enrollment_url()`, which does live in the beta namespace.